**`credential_read_only` versus `credential_host_in_use`**

`credential_read_only` (`400`) and `credential_host_in_use` (`409`) both trace back to a read-only credential in a Bundle, but different requests trigger them in the Claude Tag API, a beta for Claude Enterprise organizations only. The first answers an attempt to update or delete the read-only credential itself; make that change in claude.ai. The second answers a request whose `allowed_hosts` covers a host that the read-only credential also covers. Either drop the host, or remove it in claude.ai from the credential in `error.details.credential_id`.